**Briefing: TikTok Ads Optimizer - Automations.app**

TikTok Ads Optimizer - Automations.app is a plugin listed in the Claude marketplace on claude.com. According to its listing, it audits TikTok Ads campaigns, diagnoses Pixel and Events API, plans Spark Ads and creative tests, and reviews Smart+, budgets, targeting and catalog performance. The plugin includes 11 agent skills, which the listing describes as read-only. Each skill has its own name and a stated job.

Three of those skills show the plugin's range, from finding a problem to drafting something to test.

**Finding the bottleneck.** `tiktok-ads-account-audit` examines TikTok campaign performance and isolates where a campaign is being held back. The listing names four kinds of bottleneck: measurement, delivery, creative and conversion.

**Planning the response.** `tiktok-ads-action-plan` starts from TikTok campaign findings that have been verified. It turns them into two things, an optimization plan backed by evidence and a review checklist.

**Working on the ads themselves.** `tiktok-ads-creative-retention` reviews vertical TikTok ads and interprets video retention, meaning how well a video keeps its viewers watching. It then drafts testable variants of three parts of an ad: the hook that opens it, the proof behind its claim, and the CTA, or call to action.

The outputs differ by skill. The account audit yields an isolated bottleneck, the action plan skill yields a plan and a checklist, and the creative retention skill yields draft variants meant for testing.